Reconciling the company card, an operations coordinator at a video production house finds that Anthropic charged $900, while the invoice total says $1,000. He wonders whether the remaining $100 is still owed.

He is comparing the statement with the wrong line. On an invoice for a Claude Team plan purchased directly on the web, the figure to match is "Amount due." It equals the invoice total minus any applied balance, and it is what the organization's payment method was charged.

An applied balance is a credit already on the organization's account, from a credit note or an earlier overpayment, that Anthropic uses automatically to pay part or all of an invoice. In the coordinator's case, a $100 applied balance against the $1,000 total leaves an Amount due of $900, which agrees with the card statement. Nothing further is outstanding on that invoice.